Waiting on a longer review doesn't have to mean waiting with no tier at all. If Anthropic finds that an organization qualifies for a lower tier than the one it requested, it grants that lower tier while the remainder of the application is still under review. The condition is that the applicant actually qualifies for the lower tier. This rule covers applications for Red Team Access and Specialized Access in the Cyber Verification Program (CVP).